**A temp folder written as `~/tmp`**

A temporary folder given as `~/tmp`, with the `~` left unexpanded, is not a full path. Claude Code 2.1.359 (January 5, 2027) started warning about values like this one. Two sources of the temp location are covered by the warning: the system temp folder and the `CLAUDE_CODE_TMPDIR` setting. If either of them holds something other than a full path, that version of Claude Code warns about it.